Two different delays matter when an application streams a Claude response: the pause until the first token appears, known as time to first token (TTFT), and the pace of the tokens that follow, measured as output tokens per second (OTPS). Claude Platform has a feature that raises the second figure but does not target the first, and its effect shows most clearly in streamed messages, with which it works. That feature is fast mode.